**Q: How much does the Zoom plugin for Claude list for room devices, locations and tags?**

The Zoom plugin in the anthropics/knowledge-work-plugins repository has a rest-api skill containing `rooms.md`, an endpoint inventory for the Zoom Rooms API. It groups operations by API tag, meaning the category heading each endpoint is filed under. The Zoom Rooms Devices tag has 2 operations, Zoom Rooms Location has 10, and Zoom Rooms Tags has 7. Every path is relative to the base URL `https://api.zoom.us/v2`, so `/rooms/locations` becomes `https://api.zoom.us/v2/rooms/locations`. The file describes itself as a mirror of the official Zoom API Hub OpenAPI document for Rooms, and those three groups are part of its total of 121 operations across 10 tags.